Zoom Realtime Media Streams (RTMS) has a two-phase WebSocket architecture, according to the zoom-rtms skill in the partner-built Zoom plugin for Claude. The two phases are a Signaling connection and a Media connection. The skill summarizes the RTMS lifecycle as a four-stage sequence:

```
Webhook -> Signaling -> Media -> Streaming
```

The design is documented in the skill's `concepts/connection-architecture.md`, and the sequence in `concepts/lifecycle-flow.md`.